Scrolling back through a week of Claude Code sessions, Ravi notices that he typed nearly the same explanation four times: how his team lays out a how-to document. He has heard that Claude Code can be customized, but he is unsure what deserves the effort.

The rule of thumb for Claude Code skills answers this. If you keep explaining the same thing to Claude, that explanation is a skill waiting to be written. A skill is a markdown file, `SKILL.md`, with a name and description in its frontmatter and instructions below. Ravi takes the layout explanation he has been retyping, puts it in the instruction part, and writes a description saying it is for how-to documents. Claude then applies it automatically whenever the task comes up.